For an application that asks about events from September 2026, the choice of Claude model affects whether that month falls inside the model's most dependable knowledge. It lies after the June 2026 mark of Claude Mythos 5.2, Claude Fable 5.2 and Claude Haiku 5.5, but before the October 2026 mark of Claude Opus 5.6 and Claude Sonnet 5.6. Anthropic publishes this date for each model as its reliable knowledge cutoff.